**First time touching a Claude Enterprise MCP tunnel. We picked "Your own CA" for the Helm install, and I'm unsure what order things go in.**

There are four steps, and they run in this sequence:

1. Create a certificate authority (CA) for this tunnel only, which gives you `ca.crt` and `ca.key`.
2. Add the CA to the tunnel, working with an Owner.
3. Give the CA to the setup component. Replace the `certificates` block in `values.yaml`, then create the Secret from the directory that holds both files.
4. Move `ca.key` out of the directory where you made it and into your secrets manager.

Step 3 looks like this:

```yaml
certificates:
  caSecret: tunnel-ca
```

```bash
kubectl -n mcp-tunnel create secret generic tunnel-ca \
  --from-file=ca.crt --from-file=ca.key
```